Planning next quarter's work on a ski-resort concierge agent, a product engineer adds a ticket reading "have Claude tidy up the agent's long-term notes" and needs to list what must be in place before anyone starts coding.

The matching feature in Claude Managed Agents is Dreams, in which Claude reads a memory store (notes the agent saved while working) plus past session transcripts and writes a reorganized store. The ticket should record three things:

- **Status:** Dreams are in research preview, offered on the Claude API.
- **Access:** it has to be requested, using the form at https://claude.com/form/claude-managed-agents.
- **Beta headers:** two apply, `managed-agents-2026-04-01` and `dreaming-2026-04-21`.

Because access is granted by request, submitting the form belongs at the top of the ticket, ahead of the code that creates the first dream.